The calculated data document is the Allotrope Simple Model (ASM) record for a value computed from raw measurements. The field classification guide of the instrument-data-to-allotrope skill (Bio-Research plugin) illustrates its structure with three fields. `calculated-data-name` names the quantity, `calculated-result` is an object holding a `value` and a `unit`, and `calculation-description` states the computation.

```json
{
  "calculated-data-name": "viability",
  "calculated-result": {"value": 95.2, "unit": "%"},
  "calculation-description": "viable cells / total cells * 100"
}
```